The same tool call can be readable to an intermediary on one hop and unreadable on the next. With an MCP tunnel in Claude Enterprise, the traffic from Anthropic to your proxy is encrypted by a TLS session, and a system that does no more than forward or log it sees neither requests nor their credentials. From the member's app to Anthropic, however, tool arguments and results are readable, and so are secrets you send to Anthropic, such as an OAuth client secret or an MCP server token. The intermediary in both cases is Anthropic's content delivery network (CDN).